Dmitri handles security operations for a software company. He wants to throttle calls to one expensive tool on an internal Model Context Protocol (MCP) server, and he wants dashboards that show which methods clients use most. His rate limiter and his monitoring stack see only a stream of POSTs to the same path.

MCP proposal SEP-2243, created 2026-02-04, names both of these problems. When MCP fields live only in the JSON-RPC body, observability tools get limited visibility into MCP traffic patterns, and rate limiters and web application firewalls (WAFs) cannot apply policies based on MCP-specific fields. The proposal exposes those fields as HTTP headers on the Streamable HTTP transport, including `Mcp-Method` and, for tool calls, `Mcp-Name`, giving Dmitri's tools something to key on. SEP-2243 is Final and kept as a historical record, so he should verify details in the current MCP specification.